**A form builder with a new output shape for every customer**

A form-building product lets each customer define custom fields. For every form, the backend generates a JSON output schema (a description of the JSON shape the reply must follow) and sends it to Claude Sonnet 5.6 on the Claude API. After many new customers join in one afternoon, requests come back as HTTP 429 with the error code `schema_compilation_rate_limit_exceeded`.

On Claude Opus 5.6 and Claude Sonnet 5.6, this code means that the organization has used up its share of time to compile JSON output schemas. It is a separate cause from the per-minute request and token limits.

Two fixes apply: retry later, or send fewer different schemas. The form builder can requeue the failed requests for a later attempt. It can also group similar forms under one shared schema, which reduces the number of distinct schemas it sends.